A logistics company's backend engineer, Tomás, maintains an MCP server that plans delivery routes in the background. When a client asks to stop a planning job, his handler sends back a paragraph describing the job, and it reports success even for job IDs that never existed.

The MCP Tasks Extension (SEP-2663, created 2026-04-27, Final) defines the reply. A task is asynchronous work identified by a `taskId`, and `tasks/cancel` is the request to stop it. The server MUST acknowledge that request with an empty result, and `resultType` on it MUST be `"complete"`:

```typescript
type CancelTaskResult = Result; // empty acknowledgement
```

```json
{ "jsonrpc": "2.0", "id": 7, "result": { "resultType": "complete" } }
```

If the `taskId` matches no known task, the server SHOULD return a JSON-RPC error. Tomás drops the paragraph and adds that error path. Protocol changes after the SEP's finalization appear in the current MCP specification.